To see how what people say about a topic connects with how people actually use Claude, Anthropic may pair a participant's interview answers with information about that person's Claude usage. The usage information takes the form of summaries that are aggregated and privacy-preserving, and automated techniques do the analysis by grouping related responses. This practice applies to the research survey tool Anthropic Interviewer, for sessions completed on or after March 23, 2026.